Trying several approaches from one shared starting point calls for branching an existing conversation. The Claude Agent SDK for Python has supported this since version 0.1.0, which introduced session forking as a new feature. A developer resumes the earlier session and sets the option that creates the branch, whose name is `fork_session`.